`end=""` and `flush=True` are two extra arguments given to Python's `print` when displaying a Claude reply streamed from the Messages API with the Anthropic Python SDK. The first, `end=""`, leaves out the newline after each piece of text, so the pieces join into a single reply. The second, `flush=True`, puts the words on screen right away. In this code, `client` is `anthropic.Anthropic()`, and `...` stands for the `model`, `max_tokens` and `messages` arguments.

```python
with client.messages.stream(...) as stream:
    for text in stream.text_stream:
        print(text, end="", flush=True)
```